Bookmarking seemed sensible. A developer on a laundromat chain's machine-maintenance scheduler saved the local address where he had been watching his agent run, and the next morning the bookmark no longer got him in.

That address came from the Anthropic CLI's `ant beta:sessions connect <session-id> --web`, which serves the Console's viewer for a Claude Managed Agents session from `127.0.0.1`. The URL that it prints is deliberately short-lived: it can be opened one time, and that opening has to happen within two minutes. The tab that used it can be reloaded without trouble. A second tab, another browser or a later visit from a bookmark needs a new URL, which means running the command again:

```sh
ant beta:sessions connect sesn_011CZkZAtmR3yMPDzynEDxu7 --web
```

The command is therefore the thing to save, not the link. The local server itself runs only until Ctrl+C.